When the average person has seen an ad more than 3-4 times in a month, the audience for that ad is exhausted. The metric that counts these repeat views per average person is called frequency. Both the definition and the monthly threshold come from Anthropic's Small Business plugin, where the ad-manager skill's diagnostics reference lists frequency among the metrics used to read an ad account.